**Five environment files, one line that must differ**

Each customer of an endpoint protection product picks where its AI calls run, so the verified vendor keeps a separate environment file per platform. A new hire tidies them by making the Claude Mythos 5 model name identical in all five.

Four files are right after the cleanup and one isn't. Amazon Bedrock alone puts a prefix on the model ID:

| Platform | Model ID |
| :-- | :-- |
| Claude API | `claude-mythos-5` |
| Amazon Bedrock | `anthropic.claude-mythos-5` |
| Microsoft Foundry | `claude-mythos-5` |
| Claude Models on Google Cloud (Google managed) | `claude-mythos-5` |
| Claude Models on Google Cloud (Anthropic managed) | `claude-mythos-5` |

The fix is to restore `anthropic.` in the Amazon Bedrock file and leave the rest bare. Claude Mythos 5 is available only to organizations verified through Anthropic's verification programs.